Tom moved from Toronto to Chicago for a nursing job and kept his Canadian savings account. He wants Claude to show it beside his new American checking account, and he'd like a downloaded copy of the whole layout as a backup.

Personal Finance, Claude's beta for Pro, Max, and Ultra plans in the US, covers part of this. It links US banks only, so the Chicago account can be linked and the Canadian one can't. The backup won't work either, because data exports don't yet include the saved Personal Finance dashboard, the page of widgets showing spending, cash flow, and bills. One more current limit concerns where he opens it: Personal Finance isn't available in Claude Duet. He can use it on the web, Claude Desktop, Claude for iOS, and Claude for Android.